**Q: I need to sort records into categories using some fairly tangled business rules, and I have very few labeled examples. Does Anthropic have a worked example for that?**

Yes. The classification guide in Anthropic's claude-cookbooks GitHub repository, under `capabilities/classification`, teaches how to use Claude for classification tasks. It is aimed especially at scenarios with complex business rules and limited training data, which matches your case. The folder has three parts. The notebook `guide.ipynb` is the main tutorial, the `data/` folder holds data files for examples and testing, and the `evaluation/` folder holds evaluation scripts that use Promptfoo, a tool that sends prompts to language models and tests the responses. Instructions for running those scripts are in `evaluation/README.md`.